**Do two Managed Agents runs share a container?**

*Say I kick off the same agent twice on Claude Managed Agents. Both runs call `bash` and `write`. Same box or separate ones?*

Separate ones. Claude Managed Agents provisions a sandboxed container for each session, and a session is one run of an agent. Two runs mean two sessions, so each gets its own container, and the agent's tools execute inside the container that belongs to that session.

The exception is an environment of type `self_hosted`. With that setting, the tools execute on your own worker, so the container that Anthropic provisions is not where those calls run.